**We're building a general chat assistant, and most messages are small talk, translations or requests for poems. If the code execution tool is always in the request, will Claude fire off commands for all of that?**

It won't. Listing the code execution tool in a Claude API request makes it available, and a supported model such as `claude-opus-5-6` then weighs whether running code would help with the message at hand. It answers directly, with no code, when the request is conversational, creative or factual. The same goes for translations, simple unit conversions, simple arithmetic and well-known math facts.

So "say good morning in Spanish" or "what is 12 plus 7?" gets a plain text reply even though the tool is attached. For a borderline request where you do want execution, ask for it explicitly.